Priya, an operations analyst at an insurer, has been asked to pilot Claude for prior authorization reviews. A colleague hands her a downloaded skill and suggests she upload it as is and start running cases that afternoon. Her team's process has its own steps, and she is unsure whether the package is a finished product.

What she has is the Prior Auth Review skill for Claude, and it is a sample skill. It gives users a starting point to customize for their own use cases. Before using it, Priya should review its README.md file. She then goes through the skill thoroughly and makes edits and adjustments so that it fits her team's workflows. The skill digests request packet documentation and performs initial checks, and those checks still need to be verified by a human reviewer once her customized version is in use.